Emergent's roadmap, at the time of Anthropic's case study, had near-term and medium-term parts. In the near term, the Claude-powered coding platform was developing mobile and desktop application capabilities. Medium-term projects included voice coding, in which users describe applications verbally while Emergent builds them in real time, and screen sharing functionality that lets users point at problems for the agent to fix.